**Session files that might have survived cleanup**

When a runner intends to delete a session's files, some of them may nonetheless stay on the disk. Operators who want to know which files are affected can read their names in the log. Claude Code version 2.1.359 (January 5, 2027) added that log warning, and it applies to the Claude Code self-hosted runner.